The system prompt of a garden-planning chatbot ends with a hopeful line: "Do not save this conversation." Its developer added the sentence as a home-made way to keep exchanges with the Claude API (`api.anthropic.com`) from being stored.

What the developer is reaching for is zero data retention (ZDR), an arrangement enabled for an organization. It prevents prompts and responses from being stored at rest after the API response is returned. On the Claude API, the way to request it is to contact the Anthropic sales team at claude.com/contact-sales.

Two limits are worth knowing before asking. ZDR covers eligible features only: the Messages API is eligible, while the code execution tool is not. Anthropic may also retain data where the law requires it, and if automated trust and safety systems flag a chat or session, inputs and outputs may be kept for up to 2 years.